**Q: Our release script already handles git tagging. Am I forced to switch to `claude plugin tag` for Claude Code plugin releases, or will a normal git tag work?**

A normal git tag works, provided it follows the `<plugin-name>--v<version>` format:

```bash
git tag secrets-vault--v2.1.0
```

The condition is that keeping versions aligned becomes your job. The `version` in `plugin.json` and the `version` in the marketplace entry must stay in sync, and the version in the tag should match `plugin.json` at that commit. `claude plugin tag` checks that the manifest and marketplace entry agree when the plugin directory is inside a marketplace checkout; with direct tagging, your script or your release process has to cover that.